# Decision Guide: Keeping Claude Cowork Work Local or Separate

People on Pro, Max, and Ultra plans sometimes want a task kept apart from something: from the cloud, from their memory, or from another part of their life. Each wish has a different answer.

**"I want new tasks to run only on my computer."** Choose Claude Code in the desktop app. It runs on your computer, and your folders and history stay there. Claude Cowork cannot be set to do this on these plans. Its "Only on your computer" option in Settings > General was removed on October 6, 2026, when new tasks began running in the cloud on every surface. Users who still had the option selected were switched over, with a notice, the next time they opened the desktop app, and they could not return to the old arrangement.

**"I want this one task to ignore my memory."** Stay in Cowork. Before starting, open the "+" menu and switch "Memory" off. The task then neither uses your memory nor adds to it.

**"I want work and home kept apart."** Use a separate account for each. Shared logins aren't supported.

| Goal | Use |
|---|---|
| New task stays on the computer | Claude Code in the desktop app |
| Task runs without memory | "Memory" off in the "+" menu, before starting |
| Work and home stay separate | One account for each |